The reg-gap-analysis skill, from the ai-governance-legal plugin in Anthropic's anthropics/claude-for-legal repository, is meant for two occasions: when an AI regulation moves, and when a team learns about one it missed. Its description lists the user phrases that should trigger it: "new reg just dropped", "does [regulation] affect us", "gap analysis for EU AI Act" and "compliance check against [AI law or guidance]". Pasting regulatory text is also a trigger.